**Q: Threat-modeling question. If our code mixes up access tokens from Claude Platform OAuth, whose bill could each token end up charging?**

That depends on the connection the token belongs to, a connection being the record of a link to your app. An access token from a customer's connection can bill that one customer and nobody else, so Acme's token can't charge Globex. An access token from a sign-in connection, which ties a person's Claude account to your app, can't bill anyone at all.

If your code picks up Acme's token while serving Globex, the only party that token is able to bill is Acme. Keep each token stored with the connection it was returned for. Claude Platform OAuth is a Beta Service and might not be suitable for production use.